# How to alert on persistent local session 503s in the Compliance API

An overall 503 count is a weak alarm for Compliance API local session exports (local sessions are those run on users' machines). Two of the conditions depend on a single organization rather than on load, so group failures by organization and message body.

**1. Count "Captured content" failures per organization.** The messages endpoint returns "Captured content is temporarily unavailable. Try again shortly." for ordinary brief failures. In an organization using customer-managed encryption keys, it returns the same text for each page holding content that the key cannot decrypt, whether the key was disabled, revoked or destroyed, or cannot be reached. That failure lasts until the key is usable. No separate message exists for it, and it never shows up as `not_captured`. Repetition within one organization is the sole evidence, so the alert must track repetition.

**2. Track retention overrides failures across runs.** "The local-sessions index cannot currently evaluate retention overrides for this page. Try again later." means a retention or data-handling setting on at least one requested session could not be evaluated yet. It stems from the data and settings of the organization that ran the session, and it can continue for an extended period. The exporter should not keep a walk open for it, so measure it from run to run.

**3. Route each alert.**

- Any of the four local session 503 conditions (index, captured content, retention overrides, session tags) that recurs across runs goes to your Anthropic representative with the `request-id` response header.
- A customer-managed key case goes to the key's owner first. Escalate it only if the error continues while the key is usable.
- For a suspected service-wide incident, look at status.anthropic.com.